**What happens to items after the regulatory feed filter**

Comment deadlines on proposed rules (NPRMs) ranked above "skip" go to the comment-tracker automatically, but only when tracking is enabled. Items in the top tier, "always material", that probably affect a policy lead to an offer to run policy-diff rather than an automatic run. Gaps uncovered by such a diff pass to gap-surfacer to be tracked. These three routes are the handoffs defined by `reg-feed-watcher`, a skill in the regulatory-legal plugin of Anthropic's claude-for-legal repository.